**Would hitting Sync repeatedly in Argo CD eventually get an MCP tunnel past a failed setup? (Claude Enterprise, default install name.)**

Repeated syncing isn't the recovery procedure; three steps come in a fixed order.

1. Read the setup error and correct it. If that error's fix calls for running setup again, do so before continuing.

```bash
kubectl -n mcp-tunnel logs job/mcp-tunnel-setup
```

2. Delete the setup Job and the other objects that the failed sync left behind. This removes the Job's log too.
3. Start a new sync.

One repeat is legitimate: if the new sync fails immediately and shows the first sync's message, sync once more. An install with another name uses that name in place of `mcp-tunnel`.